Dmitri is a developer building a change log for a hospital group's governance committee. Each entry has a column labeled "our decision or the vendor's", and so far he has filled it in by hand.

For the unified HIPAA configuration, the Compliance API supplies that value. This configuration extends the HIPAA configuration to unified Claude, Claude Code cloud sessions and other cloud features, and `GET /v1/compliance/activities` reports its enablement as `org_hipaa_full_configuration_enabled`. The activity's `reason` field says why it was enabled:

- `"admin_opt_in"` means an administrator of the organization enabled it.
- `"enabled_by_anthropic"` means Anthropic enabled it for the organization.
- `"unspecified"` is the remaining possible value.

Dmitri can map the first value to "our decision" and the second to "the vendor's". He can flag the third for manual follow-up.